An engineer who needs a token to install or run a Claude Enterprise MCP tunnel gets it from someone else unless they hold the right role. Tell that person which tunnel it is for, because a token works for one tunnel alone, and what lifetime you want, because they select it at creation. Per tunnel, the ceiling is 20 of each kind, connect and setup. The person to ask is an Owner or Primary Owner, and the place where they create it is claude.ai.